Metadata for local sessions in Anthropic's Compliance API, meaning sessions on users' machines, comes from the list and retrieve endpoints. It covers owner (`user.id` and email address), organization, workspace, `product_surface`, `created_at`, and `updated_at`, and it has no `status`. Metadata for remote sessions, which run in the cloud, comes from the list endpoint and covers owner, organization, status, timestamps, `product_surface`, and `scheduled_task_id`.